**Q: Our long conversations on the Claude API rely on context editing. If a message thread rules out something like that, how do I choose?**

Measure the two as alternatives. Context editing clears older content on the server, compaction summarizes it, and a message thread lets later calls send only new messages. All of them target the same long conversations. Where the thread excludes a latency lever your workload needs, run one version with the thread and one with that lever, then compare. If you are searching over combinations of changes, treat them as alternative combinations.

Be careful with any substitute offered in the excluded lever's place. It changes what the model reads, so check recall on your eval again rather than reusing the earlier result.